# The `/revise-claude-md` Command: An Overview

Anthropic's claude-plugins-official GitHub repository includes a plugin called claude-md-management, which helps maintain CLAUDE.md files, the project memory that Claude Code sessions draw on. One of its two tools is the slash command `/revise-claude-md`. The other is a skill, claude-md-improver, which audits CLAUDE.md files against the current state of the codebase.

The command is a Markdown file that opens with frontmatter, a short block of metadata:

```
---
description: Update CLAUDE.md with learnings from this session
allowed-tools: Read, Edit, Glob
---
```

The description states the purpose, and the `allowed-tools` line names three tools: Read, Edit and Glob. The instructions that follow tell Claude to look back over the session for lessons about working with Claude Code in that codebase, and then to add context to CLAUDE.md that would help future Claude sessions be more effective. The plugin's README suggests using it at the end of a session that revealed missing context.

Five steps make up the procedure:

1. **Reflect** on the context that was missing during the session.
2. **Find CLAUDE.md Files** in the project.
3. **Draft Additions** that record what was learned.
4. **Show Proposed Changes** to the user.
5. **Apply with Approval**.

The fifth step keeps the user in control of the result. Claude is told to ask whether the user wants the changes applied, and the rule is stated directly: "Only edit files they approve." Under these instructions, a file that the user has not approved stays as it was.